**Q: Zoom meeting UUID has a slash in it. How do I put it in the recordings URL?**

Encode it twice. The Recording Download Pipeline guide in the partner-built Zoom plugin (anthropics/knowledge-work-plugins) says to double-encode a Zoom meeting UUID if it contains `/` or `//` before placing it in the recordings API URL. In JavaScript, that means nesting one `encodeURIComponent` call inside another:

```javascript
// Double-encode UUID if it contains / or //
const encodedUuid = encodeURIComponent(encodeURIComponent(meetingUuid));
```

The guide does this at the start of `deleteZoomRecording`, its function for removing a meeting's cloud recordings, and inserts the result into `https://api.zoom.us/v2/meetings/${encodedUuid}/recordings`. The example code applies the double encoding to every UUID it receives and does not test for a slash first.